**Route added, proxy settings done. Anything left to check before I apply the authorization server change to our running MCP tunnel stack in Claude Enterprise?**

Check the proxy's server certificate. A new route creates a new tunnel hostname, such as `https://auth.abc123.tunnel.anthropic.com` for a route named `auth`, and the certificate has to cover it.

If the proxy has a wildcard certificate, it already covers the new hostname and nothing needs to change. The certificate from the setup component is of that kind. With any other kind of certificate, renew it with one that covers the new hostname along with the existing ones. After that, apply the change to the running stack, on each cluster or host that runs it.